The `example-skill` template in Anthropic's claude-plugins-official repository sets out five guidelines for the content of a Claude Code plugin skill:

1. **Clear purpose**: state what the skill helps with.
2. **When to use**: define activation conditions.
3. **Structured guidance**: organize information logically.
4. **Actionable instructions**: provide concrete steps.
5. **Examples**: include practical examples when helpful.

Only the fifth guideline carries a condition, since examples are recommended when they help.